The context window in Claude Code is the amount of space Claude can hold in its memory. What fills that space is called context, and it serves as Claude's working memory during a session. The window has a finite size and cannot take in material without limit. For that reason, a Claude Code user benefits from optimizing how the space gets used, for example by writing specific prompts and by checking which kinds of content consume the most room.